Claude's voice mode (talking with Claude) and dictation (speaking prompts) were in beta for languages other than English as of Anthropic's Claude changelog entry of December 17, 2026. That beta was not limited to a particular tier. Anthropic described it as available on all plans and named Free, Pro, Max, Ultra, Team, and Enterprise among them.